# Where the MCP Inspector keeps authorization data

The MCP Inspector has three clients (web, CLI and TUI), and a login completed in one is usable in the others. The data behind that login is divided among four places according to how sensitive it is and how widely it applies.

**OAuth state that is not secret** goes to `~/.mcp-inspector/storage/oauth.json`. This file holds discovery metadata, PKCE verifiers, the granted scope and public client ids. Entries are keyed by canonicalized server URL, and the file is written owner-only. Its location can be moved. Every client looks first at `MCP_INSPECTOR_OAUTH_STATE_PATH`, next at `<MCP_STORAGE_DIR>/oauth.json`, and falls back to the default path last.

**Settings for the whole installation** go to `~/.mcp-inspector/storage/client.json`: the client metadata URL, the enterprise identity provider (IdP) and the web callback path. The **Client Settings** dialog in the web client writes this same file. On the command line, `--client-id`, `--client-secret` and `--client-metadata-url` take precedence over it.

**Settings for one server** sit in that server's `oauth` block in the catalog file. The block carries the client id/secret, the scopes, the enterprise-managed flag, the DPoP setting for sender-constrained tokens, and the step-up policy, which governs requests that need more scopes than the current token has.

**Secrets** go to the secret store, which is the OS keychain when one is reachable. This group covers access and refresh tokens, client secrets and private keys, registration access tokens, IdP session tokens and DPoP keys. None of them is written to `oauth.json`, so a reader who opens that file to look for an access token will not find one.